**Q: Defense side. What earns a 🔴 from the litigation-legal chronology skill?**

Under the defensive framing of this skill, from Anthropic's claude-for-legal repository, the 🔴 significance tag goes to events that do one of three things. They break elements of the claim, as with a failure of causation, notice or reliance. They open statute-of-limitations or jurisdictional defenses. Or they support affirmative defenses, for which the skill lists release, waiver, assumption of risk and comparative fault. Two other tags complete the scale for a defendant: 🟡 marks events that undermine the plaintiff's narrative, and ⚪ marks background.